**Glossary for programmatic tool calling on Claude Platform**

Programmatic tool calling lets Claude call a developer's tools from Python code that it writes and runs in a sandbox. These terms appear in its requests and responses.

**Code execution tool.** The `tools` entry `{"type": "code_execution_20260120", "name": "code_execution"}`. The feature requires it, at that version or a later one.

**`allowed_callers`.** A field on a custom tool definition. Setting `"allowed_callers": ["code_execution_20260120"]` makes the tool callable from Claude's code in a request that also carries the code execution tool.

**Container.** The sandbox where the code runs. Because the feature is built on code execution containers, data is retained up to 30 days and the feature is not eligible for zero data retention (ZDR). Its status is stable on the Claude API, Claude Platform on AWS, Claude Models on Google Cloud (Anthropic managed) and Microsoft Foundry (hosted on Anthropic).

**Paused response.** What the API returns when the code calls a tool. It has `stop_reason: "tool_use"`, a `container` ID, and a `tool_use` block that names the tool, for example `query_database`.

**`caller`.** A field inside that `tool_use` block that identifies the code execution run responsible for the call.

**Tool function.** The form a tool takes inside the container. Its only parameter is a dict of arguments, and its return value is a string: the text of the `tool_result` that the developer sent. Code that needs structured data parses the string:

```python
rows = json.loads(await query_database({"sql": "<sql>"}))
```